Two agents run at a translation agency. The job-assignment agent uses Claude Sonnet 5.6, and an older glossary-lookup agent uses Claude Haiku 4.5 with a fixed token allowance for reasoning. The team wants both to reconsider after every function result and assumes one shared setting will cover them.

On the Claude API this behavior is called interleaved thinking, meaning Claude thinks between tool calls. How a request gets it depends on the thinking mode:

| Mode | `thinking` value | How to get interleaving |
| --- | --- | --- |
| Adaptive | `{"type": "adaptive"}` | Automatic |
| Manual extended (legacy) | `{"type": "enabled", "budget_tokens": N}` | Add the `interleaved-thinking-2025-05-14` beta header |

Claude Sonnet 5.6 (`claude-sonnet-5-6`) always uses adaptive thinking, so that agent needs no change. Claude Haiku 4.5 (`claude-haiku-4-5-20251001`) supports manual extended thinking only, so its agent sends the header. The manual setting can't be shared, because Claude 4.7 and later models return a 400 error for it.